# Worked example: giving a self-hosted Managed Agents deployment a memory store

A team whose services are written in Ruby wants a Claude Managed Agents (beta) deployment to run in a `self_hosted` environment, where their own worker process executes tools. The agent should keep notes in a memory store, which Anthropic hosts and which appears to the agent as a directory.

**Is the resource allowed?** Yes. Self-hosted environments accept exactly one resource type, `memory_store`. Adding a `file` or `github_repository` would produce a 400: "Environment env_... is a self-hosted environment. `resources` are not supported with self-hosted environments." Deployments obey this rule just as sessions do.

**Does the platform allow it?** The team confirms that it is on neither Claude Platform on AWS, which rejects memory stores for self-hosted sessions at session create, nor Claude Models on Google Cloud (Anthropic managed), which does not support them on self-hosted sessions. On those two platforms the store would have required a `cloud` environment.

**Which worker?** Ruby is out, as self-hosted memory stores are not available in the Ruby, C#, Java, PHP or Rust SDKs. The `ant` CLI worker is out too, since it does not mount stores. That leaves `EnvironmentWorker` in Python, TypeScript or Go, and the team picks Python.

**How is the store attached?** An engineer opens the Console deployment form and finds no memory store option, because the form omits it for self-hosted targets. The team attaches the store through the API instead. An SDK would also serve.

**What does the agent see?** `EnvironmentWorker` downloads the store to `/mnt/memory/<store-name>/` and syncs at intervals. A `cloud` environment would have presented a live FUSE mount from Anthropic at `/mnt/memory/<name>/`.